# Code review: the "after enrollment" screen

The change under review is a Python service on the Claude API. It creates a Verification Portal enrollment link for a user profile, the record that identifies one end customer's traffic:

```python
import anthropic

client = anthropic.Anthropic()

action_url = client.user_profiles.action_urls.create(
    "uprof_011CZkZCu8hGbp5mYRQgUmz9",
    action={"type": "enroll_end_user"},
)

print(action_url.url)
```

The call is correct. The comments concern the plan in the pull request description for what follows it.

**"Wait for the portal to redirect back, then mark the customer enrolled."** No redirect will come. The customer remains in the portal after linking, and Anthropic doesn't inform us that the link was made. Add text beside our enrollment button asking the customer to return to our product when done.

**"Treat the cyber program as on if the profile's `programs` has a `cyber` key."** This test passes for everyone, since each user profile includes each program key, `efs` (Enterprise Frontier Safeguards) among them. Read the key's value: it may be `null`, and the program applies only when it is an object with `status` equal to `active`. Our Go service should read `Programs` and `Cyber`, the same names the C# SDK uses.

**"Enable zero data retention for customers who applied through the link."** The description notes that Anthropic told us our customers apply for zero data retention (ZDR) this way. An application is not sufficient. Verify that the customer's data retention exemption is `active` first. ZDR has its own status field, so the `cyber` check can't stand in for it.